Specifications such as a 1M-token context window, 128K tokens of maximum output, and prices of $2 and $10 per million input and output tokens describe what Claude Sonnet 5 offers and costs. They do not answer a colleague who asks about the model's safety testing. For that question, the material to share is the account of safety evaluations and deployment decisions for Claude Sonnet 5. Anthropic publishes it as the Claude Sonnet 5 system card, and the link is https://www.anthropic.com/claude-sonnet-5-system-card.